When a display is larger than 1024x768, a custom computer use implementation can shrink each image to that size, have the model work with the smaller version, and convert the coordinates proportionally back to the display's original resolution. The target of 1024x768 is the XGA standard. Using XGA, and handling higher resolutions in this way, is the advice that the README of the Anthropic Computer Use Demo in anthropics/claude-quickstarts gives to people building computer use on their own.